Azure Log Analytics is the service for querying and analyzing request/response logs from Claude in Microsoft Foundry. It sits beside Azure Monitor, which covers a different need: tracking API usage, latency and error rates. Both follow the standard Azure patterns for monitoring and logging, applied to your Claude usage.